Kenji maintains an internal lookup service that returns product prices to colleagues working in Claude Code. When their connection drops in the middle of a lookup, they are told the tool may have run and that they should check before retrying. For a lookup that changes nothing, that check is wasted effort.

His service is an HTTP MCP server, which supplies tools to Claude. When a call loses its connection before the server answers, Claude Code can't tell whether the tool ran and reports `MCP server "<name>" connection closed before the tool call was answered`.

As the server's builder, Kenji can mark the lookup tool as safe to repeat, so that Claude Code can repeat a lost call. The marking is only for tools that are safe to call twice. A tool that creates issues doesn't qualify, because a repeat could create a second one.